**Q: If I run `ant apply .` in my repo, what does it pick up?**

The `ant apply` command of the Anthropic CLI (`ant`) syncs Claude Managed Agents resources from files. Given `.` or any directory, it walks that directory to any depth and applies everything that looks like a resource. Four things qualify:

- any file that has a top-level `type:`
- any file sitting directly in `agents/`, `environments/`, `memory_stores/`, `vaults/` or `deployments/`
- any file whose name is or starts with `agent`, `environment`, `memory_store` or `deployment`
- any directory that holds a `SKILL.md`, which is treated as a skill

Because the walk has no depth limit, deeply nested matches are included. Preview the result without changing anything (use `ant` 2.18.0 or later):

```sh
ant apply --dry-run -v .
```